**I've heard the earnings-analysis skill uses 5% as a rough cutoff for moving a price target, and that the target can still move when estimates haven't. Is that accurate?**

Both parts are right. In the earnings-reviewer plugin from Anthropic's financial-services repository, the skill's workflow says that when estimates change significantly, by more than 5%, the price target usually changes. When they change marginally, by less than 5%, the target may be maintained. A third case sits apart from the threshold: if the investment thesis has strengthened or weakened, the target may change even without an estimate change. The wording is "Usually" and "May", so the 5% line works as a rule of thumb and leaves room for judgment.